One message from your application can answer several browser actions at once. Say a Claude Messages API response from the browser use tool holds a `navigate` block with `id` `toolu_01NRLabsLyVHZPKxbKvkfSMn` and a `read_page` block with `id` `toolu_01UvHU5cDyTZ2vXKf5wCkPqR`. Your next request can contain a single `user` message with two results in its `content`. Neither may be skipped, because an unanswered call makes the API reject the request. Each result is a `tool_result` block, matched to its call through `tool_use_id`.